How a company's shares and financials have moved is shown through a fixed group of required charts in Anthropic's initiating-coverage skill. Share price over 12–24 months is chart_01. Revenue gets three views: growth trajectory (02), by product (03) and by geography (04). Margins appear as gross margin evolution (10) and EBITDA margin progression (11), with the free cash flow trend at 12. An operating metrics dashboard (13) and a comparison of Bull, Base and Bear scenarios (14) complete the group. The skill, in the financial-services repository's equity-research plugin, lists them in its Task 4 chart index.